`abc123.tunnel.anthropic.com` is an example of a tunnel domain, and each Claude Enterprise MCP tunnel has one. Route names, the labels given to individual Model Context Protocol (MCP) servers, become subdomains of it. Name a route `docs`, and if its server's path is `/mcp`, the URL for the claude.ai connector is:

```
https://docs.abc123.tunnel.anthropic.com/mcp
```